**Q: Before I send a patch to anthropics/anthropic-cli, is there a custom house style tool that I have to learn for formatting?**

The formatter is not a custom one. The anthropics/anthropic-cli repository, home of the `ant` Claude Platform CLI, uses gofmt, which its CONTRIBUTING.md file describes as "the standard gofmt code formatter". The repository supplies a script for running it:

```sh
$ ./scripts/format
```

To format your changes the way this project expects, run `./scripts/format`, which is the command that the contributing guide lists for formatting.